Can your back end charge a Claude API request to someone using the token it got when a person signed in? No. Under Claude Platform OAuth, a beta service, signing in links a person's Claude account to your app, and the resulting access token can't bill anybody. The access token that can bill comes from a link between a customer's Claude organization (an organization account with Anthropic) and one of your user profiles, and it bills that one customer only. The first link is a sign-in connection; the second is a customer's connection.